**I've built integrations for other tools before. Now I want to make something that other people can use inside Claude. Where do I start?**

Start with Build for Claude, which is the path for anyone who wants to build a plugin or connector for other people. You build a plugin that people use inside Claude, and you list it in Anthropic's directory. A plugin is a shareable package that bundles skills, connectors, and more for chat, Cowork, and Claude Code. A connector gives Claude access to tools and data, and a skill teaches Claude how to do a task. Build for Claude is separate from Claude Platform, where developers manage their API access, usage, and billing.